A technical writer has filled in the options at the top of her team's Claude Code plugin configuration file. Below them is empty space, and she wonders whether it serves any purpose or whether she can use it to explain the current assignment.

According to the plugin-settings skill in Anthropic's plugin-dev toolkit, a `.claude/plugin-name.local.md` file has YAML frontmatter for structured settings and a markdown body after the closing `---`. The skill's template lists four kinds of content that the body can contain:

- task descriptions
- additional instructions
- prompts to feed back to Claude
- documentation or notes

Her explanation of the assignment fits as a task description, and a note on whom to ask fits as documentation. The skill's own example body does this with the lines "This plugin is configured for standard validation mode." and "Contact @team-lead with questions."